**Two effort levels in one settings file**

A single Claude Code settings file can name an effort level twice: once at the top level as `effortLevel`, and once for a particular model. For that model, the specific value beats the general one. If the top level says `low` and the entry for `claude-opus-5-5` says `xhigh`, this file's level for Opus 5.5 is `xhigh`. The winning value is the `effortLevel` field in that model's `modelSettings` entry.